"Introduction to subagents" and "Introduction to agent skills" are two short courses in the "Learn the products" group of Claude Academy. "Introduction to subagents" consists of 4 lessons and is listed at 45 min. "Introduction to agent skills" consists of 6 lessons and is listed at 1 hr. Neither listing shows a quiz or a completion badge.